Take a log of Claude API conversations, keep only the pauses between requests that lasted more than 5 minutes, and count how many of them passed the one-hour mark. If 10 such pauses include 6 or more that ran over an hour, the share has reached about 60%. At that level, neither prompt cache duration survives the typical long gap, and each return re-writes the prefix. The longer lifetime charges its higher write price for that re-write, which makes the 5-minute default cache the right choice on any Claude model.